**Research and discovery use cases of Claude for Life Sciences**

Claude for Life Sciences has six common research and discovery uses:

- Advanced data analysis and hypothesis generation synthesize data from multiple sources.
- Literature synthesis with citations draws on abstracts and full papers.
- Protocol optimization combines literature, successful existing protocols and experimental best practices.
- Single-cell data processing includes automated cell population identification.
- Experimental design automation generates literature-informed designs.
- Figure interpretation and analysis use automated visualization to speed up creating and analyzing figures.